Formal maintenance assignments in the Model Context Protocol (MCP) project do not limit where maintainers may help. Core Maintainers, who drive overall project direction, and Maintainers, who drive components such as SDKs, documentation and Working Groups, are encouraged to improve any part of the MCP project, whether or not it is formally assigned to them.